**Checking local HIPAA coverage from Claude Code**

A member of an Enterprise organization who wants to verify HIPAA coverage for Claude Code running on their own computer should look for HIPAA on the Organization configuration line. That line appears in the output of a command run after restarting Claude Code:

```
/status
```

Passing this check is not evidence that the organization has the unified HIPAA configuration, because it reflects only coverage of Claude Code (local mode).